A museum's audio-guide backend has grown its own little networking module: one function parses an agent's live output line by line, and another pulls past activity. A new maintainer wonders whether to keep patching it.

For receiving session events from Claude Managed Agents, the SDK methods are the preferred route. `sessions.events.stream()` receives events as they happen, and `sessions.events.list()` fetches the session's events. Together they replace both home-made functions.

Hand-rolled HTTP has a known trap. In Python, `requests` `timeout=(c, r)` and `httpx.Timeout(n)` reset on every byte, so a trickling connection can block indefinitely unless the loop tracks `time.monotonic()` and bails explicitly. Reconnection still needs care after the switch, because the SSE stream has no replay: on every connect or reconnect, open the stream, fetch the event list, and dedupe by event ID.